An app that wants to display, encode or analyze what a Zoom participant is presenting on screen needs the shared frames themselves. On Windows, those frames are available as raw YUV420 data, meaning separate luminance and chrominance planes, for participants who are currently sharing. The product that provides them is the Zoom Meeting SDK. This capability is described in the "Screen Share Raw Data Capture" example of the Zoom plugin, a partner-built Claude plugin in Anthropic's knowledge-work-plugins repository on GitHub.